**Q: I've always pasted Slack threads and emails into the chat when I wanted Claude to read them. That's the only way, right?**

No, pasting isn't required. Claude.ai has connectors and integrations, which link Claude to tools you use, such as Google Drive, Gmail, Google Calendar and Slack. When you enable them, Claude gets direct access to those tools as live data sources. A pasted snippet contains only the text you chose to copy, whereas a connected tool is something Claude can search itself. For a project status report, that means Claude can look through email threads, Slack conversations, Drive file updates and calendar events directly and piece together what is happening on the project.